Always allow on a Microsoft 365 connector tool means Claude may use that tool without asking anyone first. This includes "Automatically approve" mode and some scheduled tasks, such as a cloud scheduled task set to "Automatically approve" or a Claude Code routine. A tool on the Always ask setting behaves differently in scheduled tasks in the cloud: the task may wait for approval, or it may finish without that tool.